A landscaping-quote startup committed to Google Cloud wants an agent on Claude Sonnet 5.6 that makes fewer, shorter tool calls on small jobs. It must still choose between the two Google Cloud offerings.

The effort parameter fits, since it applies to every output token, tool calls included, and lower levels on Claude Sonnet 5.6 mean fewer and terser calls. For an agent built with Managed Agents, the choice is Claude Models on Google Cloud (Anthropic managed). It is the only one of the two that lists effort for Managed Agents, and it does so for the same models as its Messages API list. Set `effort` on the agent's model object or in a session's model override; left unset, a default applies that for some models differs from the Messages API default.

Claude Models on Google Cloud (Google managed) lists effort for the Messages API alone, set through `output_config.effort`.